Cost per task matters more than cost per token when choosing a Claude model. Tokens are the small units of text in which Claude usage is counted, and a more capable model generally costs more for each one. That same model often finishes a difficult task in fewer turns, however, so on long or hard work it can cost less per task overall. This is one reason Anthropic recommends starting on Claude Opus.